**Q: Setting up our own Claude plugin marketplace. Upload ZIPs or hook up Git? I assume we have to commit to one.**

You don't have to choose just one. A marketplace you create for a Claude Team or Enterprise organization gets its plugins in one of two ways:

- **Manual upload:** you upload individual plugin ZIP files through the admin UI. This suits quick iteration, one-off tools, and teams that don't keep plugins in a Git repository.
- **Repository syncing:** you connect a private GitHub or GitLab repository and Claude syncs plugins from it. This suits several developers collaborating on plugins, or anyone who wants version-controlled updates.

The two approaches can run in parallel. For example, keep a GitHub-synced marketplace for core plugins and a separate manual marketplace for ad-hoc tools.